**Per-model usage in the TypeScript Agent SDK: the `ModelUsage` type**

Result messages from the TypeScript Agent SDK (`@anthropic-ai/claude-agent-sdk`) report usage statistics for each model, and each entry has the type `ModelUsage`. Eight numeric fields are always present: `inputTokens`, `outputTokens`, `cacheReadInputTokens`, `cacheCreationInputTokens`, `webSearchRequests`, `costUSD`, `contextWindow` and `maxOutputTokens`. The dollar figure in `costUSD` is an estimate computed on the client side.

Three optional fields explain where that estimate came from.

The first is `canonicalModel`, the canonical model ID that the pricing lookup uses. Each entry is keyed by a raw model string, and that key is not always the canonical ID. It may be an alias or a provider-specific ID, for example, and in those cases `canonicalModel` can hold a different value.

The second is `provider`, which names the API backend that served the model. Values include `firstParty`, `bedrock`, `vertex`, `foundry`, `anthropicAws`, `mantle` and `gateway`. Both `canonicalModel` and `provider` require Claude Code v2.1.218 or later.

The third is `costBasis`, which requires Claude Code v2.1.246 or later. It names the price table applied to the model's latest request:

| Value | Meaning |
| :- | :- |
| `list` | List price was used |
| `managed` | A `modelPricing` table was used |
| `unknown` | Neither table matched the model ID |

The SDK bundles a Claude Code binary, and its version tracks that binary. A field that needs Claude Code v2.1.218 therefore needs an SDK release with patch number 218 or later, and `costBasis` needs patch number 246 or later.